**I symlinked `.claude/worktrees` to a bigger disk, and Claude Code won't create a worktree. Is that a bug?**

It's deliberate. Claude Code declines to create a worktree if any of three paths is a symlink: `.claude`, `.claude/worktrees`, or the worktree directory itself. The error message tells you which path is the symlinked one. Remove that symlink and try again. Versions before v2.1.212 behaved differently: when the repository had a committed symlink at one of those paths, worktree creation followed it and could end up writing files outside the repository. To keep worktrees somewhere else, create them with `git worktree add` or configure a `WorktreeCreate` hook.